An automation engineer, Priya, wrote a program that sends session events to Managed Agents and runs a deployment through the Claude API, using a Claude Console key. It fails inside her Claude Code cloud session. An Owner already allowed the Console organization at **Organization settings > Capabilities**, and the errors continue.

More changes on that page won't solve it. Starting the week of December 14, 2026, Anthropic-hosted sessions with **None** or **Limited** network access block some calls made with another organization's credential, such as a Console key. Many requests that create or change Managed Agents resources, including ones that send session events or run a deployment, fail whichever organizations are allowed on the **Capabilities** page. A program like Priya's should run outside the session: on her machine, in CI, or on her servers. She then removes the key from the places sessions read it.